**A missing video player or sign-in form on an allowed site**

An allowed page in the built-in browser of Claude Desktop on third-party (3P) can open without its video player or sign-in form when that part is served in a frame from another site. This happens where `builtinBrowserDefaultDomainPolicy` is set to `block`, the policy under which Claude opens only listed sites, because frames are then restricted to permitted sites too. The fix is to find the sites that the allowed pages embed and list each of them in `builtinBrowserAllowedDomains`.